A client-side request diff compares consecutive requests that an application sent to the Claude API, looking for edits that break preserved thinking, the check that replayed `thinking` blocks match the conversation that produced them. It has limits in both directions. It can miss what it cannot see, such as media bytes behind a URL or an edit in a part of the request that the capture left out. It can also flag changes that the API tolerates. Only the API's response is ground truth about whether the blocks survive.